**The progress bar that never finishes after archiving**

An online school grades essay batches and shows teachers a progress bar. When a teacher archives a batch midway, the bar spins forever while the code waits for a closing signal.

The grading is a workflow run in Claude Managed Agents (beta), a background program that runs many agents in phases. Archiving the session with a run open might return 400 or succeed. An archive that succeeds ends each open run with `{"type": "stopped"}`. However, the run's `workflow_run.status_ended` doesn't arrive on the event stream, and neither does the `workflow_run.phase_ended` of a phase that was still open. The client reads both by listing the session's events.

Deletion leaves less behind. After a delete that succeeds, no `workflow_run` event reports the end of the session's runs, so the app should close its progress bar on the successful delete itself.